A footwear marketer typed "beige sneaker with suede toe and ripstop body" into a prompt and got a plausible shoe that wasn't the one his company sells. He wants to know what went wrong.

The QuickDesign skill in the anthropics/claude-plugins-community repository explains this for nano-banana-2 and Seedance 2.0 R2V (reference-to-video). Given words alone, the model paints a generic sneaker that fits the description, interpolating the stitching pattern, sole color, lace weave and brand-specific silhouette. For UGC (user-generated-content style) product ads the skill counts that as a failure, since the rendered shoe doesn't look like the user's shoe.

The fix is to pass the product photo as the second `--reference-image`, which makes it `@Image2`, and prompt:

```
render the held shoe to match @Image2 exactly — replicate textures, stitching, sole color, lace pattern. Do not invent details.
```

The skill says the model then copies pixels rather than imagining.